**My spreadsheet for a Claude lead plus a low-cost helper shows big savings, since the helper's rate is so low. What am I leaving out?**

The lead's side of the exchange. A strong lead model pays roughly an order of magnitude in its own tokens to consume help from a cheap helper, so pricing only the helper's tokens misses the largest item. That overhead is why a lead-plus-helper team fails as a cost-saving design for a Claude-powered app. Cheap tokens save money when the cheap model replaces the strong one on the work, never when it is added alongside. The order-of-magnitude figure comes from representative benchmark evals; re-measure on your own eval before relying on it.